# How to Add the Optional Binary MCP Servers to the Bio-Research Plugin

Two MCP servers for the bio-research plugin (anthropics/knowledge-work-plugins on GitHub) are available as separate installations. MCP servers are the integrations through which the plugin reaches data sources and tools. These two are optional, and each requires downloading a binary file.

**Where they come up.** The plugin's `start` skill has Claude orient a researcher in five ordered steps: a welcome message, a check of connected MCP servers, a list of the analysis skills, a mention of the optional binary servers, and a closing question about how to help. The two extra servers are the subject of the fourth step, titled "Optional Setup — Binary MCP Servers".

**To get the genomics platform server:**

1. Decide whether you want what it offers, which is access to cloud analysis data and workflows. The skill calls it `~~genomics platform`.
2. Go to https://github.com/10XGenomics/txg-mcp/releases.
3. Download `txg-node.mcpb`.

**To get the tool database server:**

1. Decide whether you want AI tools for scientific discovery. This server comes from Harvard MIMS, and the skill calls it `~~tool database`.
2. Go to https://github.com/mims-harvard/ToolUniverse/releases.
3. Download `tooluniverse.mcpb`.

Each file has the `.mcpb` extension and sits on the releases page of its own GitHub repository: 10XGenomics/txg-mcp for the genomics server and mims-harvard/ToolUniverse for the tool database. The `start` skill asks Claude only to mention that the two servers are available. After that mention it moves to its fifth step and asks what the researcher is working on.